**Primary Owner and Owner: authority over Claude Enterprise spend limits**

The Primary Owner and Owners are the roles that set spend limits in Claude Enterprise. Their authority covers all three levels of the plan's hierarchical spend control system: the Organization limit for the entire org, Group controls for groups with role-based access controls (RBAC), and Individual limits for specific users. The same two roles apply at every level. When setting the Organization limit they should be careful, since all accounts lose access to Claude Enterprise once it is hit.